A maintenance engineer tries to give Claude a 1,300-page equipment manual in PDF form and gets the message "Uploaded file is too large". The file is only 80MB, far below the 500MB chat limit, so she suspects a glitch.

The cause is the page count. Claude doesn't accept PDFs over 1000 pages, and attempting to upload one produces that same error text. Retrying won't help while the manual stays at 1,300 pages.

She can divide the manual into smaller PDFs of 1000 pages or fewer and upload those. If she needs Claude to analyze the wiring diagrams too, the relevant part should be 100 pages or fewer, since longer PDFs are processed as text only.